**Worked example: projecting the cost of a larger dream from a small one**

A support agent built on Claude Managed Agents has 80 past sessions, and its developer wants Claude to consolidate them into the agent's memory. The tool for this is a dream, an asynchronous job in research preview that reads a memory store plus 1 to 100 session transcripts and writes a new, reorganized store.

*Step 1: run a small batch.* The developer submits only 8 sessions, using the Python SDK (`client` is the SDK client):

```python
dream = client.beta.dreams.create(
    inputs=[
        {"type": "memory_store", "memory_store_id": store_id},
        {"type": "sessions", "session_ids": pilot_session_ids},
    ],
    model="claude-opus-5-6",
)
while dream.status in ("pending", "running"):
    time.sleep(10)
    dream = client.beta.dreams.retrieve(dream.id)
print(dream.usage.input_tokens)
```

*Step 2: read the totals.* The dream's `usage` field, spelled `Usage` in C# and Go, holds the exact token totals. Those tokens are charged at the standard API rates of the chosen model, here Claude Opus 5.6.

*Step 3: extrapolate.* Cost grows roughly in proportion to how many sessions go in and how long they are. Ten times as many sessions of similar length should therefore cost about ten times as much. If the remaining transcripts are longer than the pilot's, the estimate has to rise with them, and in either case it is an approximation.

*Step 4: judge quality before spending more.* The developer reviews the output store and submits all 80 sessions only when the curation looks right.

*Step 5: consider throughput.* If the plan grows to many dreams, default rate limits govern dream creation during the research preview. Higher limits are requested from Anthropic support at support.claude.com.